**`expires_in` and its unit in a WIF token exchange response**

`expires_in` appears in the response when a Kubernetes pod's projected service account token is successfully exchanged for Claude API access through Workload Identity Federation (WIF). Its value is expressed in seconds. Alongside it comes `access_token`, the Anthropic credential itself, which starts with `sk-ant-oat01-`. Seeing both in the response is the way to verify that the Kubernetes setup works. A failed exchange may instead return a `401` `authentication_error`.